**Why Claude keeps prompting for GitHub writes after a wildcard `allow`**

Approval prompts continue after an admin allows a pattern like `"issue_*"`, because a narrower wildcard of that kind applies to none of the write tools of the built-in GitHub connector. In Claude Desktop on third-party inference, a prompt before every write call outside Auto mode is also what users get when no policy exists, and that prompt may let them approve for the remainder of the task. Both behaviors follow from the entry's per-tool approval field, `toolPolicy`.